**Claude Mythos 5.1 blocks are readable by Claude Mythos 5.2, not the reverse**

Claude Mythos 5.2 can read thinking blocks, the reasoning from earlier turns, written by Claude Mythos 5.1. This Python change therefore preserves an ongoing conversation's reasoning:

```python
model = "claude-mythos-5-1"  # Before
model = "claude-mythos-5-2"  # After
```

Reversing it does not. Claude Mythos 5.1 is unable to read blocks from Claude Mythos 5.2, so the Claude API drops them. The request still succeeds, and no error marks the loss.